An allow list or a block list of sites can be attached to Claude's web search and web fetch when a Swift app uses the beta Claude for Foundation Models package on the OS 27 betas. Write `.allowing([...])` for the first kind or `.blocking([...])` for the second, and pass it as the `domains` filter. Both `.webSearch` and `.webFetch`, which run on Anthropic's servers, accept that filter and also take `maxUses`, as in `.webSearch(maxUses: 5)`. Neither setting is required.